**`feedbackSurveyRate` (Claude Code setting)**

`feedbackSurveyRate` is the probability that Claude Code's session quality survey appears when a session is eligible for it. The value is a number between `0` and `1`, and `0` keeps the survey from appearing. User, project, local and managed settings files all accept the key. The survey in the VS Code extension follows the same rate.

```json
{
  "feedbackSurveyRate": 0.05
}
```